Granting `curl` read-only access to `example.com` on port 443 for every new session in the OpenShell quickstart for Claude Managed Agents takes this entry under `network_policies` in `policy.yaml`:

```yaml
  example:
    name: example
    endpoints:
      - host: example.com
        port: 443
        protocol: rest
        enforcement: enforce
        access: read-only
    binaries:
      - path: /usr/bin/curl
```

To try it on one sandbox only, pass `--rule-name example --binary /usr/bin/curl --add-endpoint example.com:443:read-only:rest:enforce`, and undo it with `--remove-rule example`. Both sets of flags belong to `openshell policy update "$sandbox"`.